# Decision guide: what should happen when an action needs permission?

In the Claude Agent SDK for TypeScript, `canUseTool` is the callback through which your app answers permission requests. Three changes between 0.3.337 and 0.3.340 affect which actions reach it and how a run ends.

**Does your app use auto mode, and does a person answer `canUseTool`?**

Auto mode runs a safety check on actions, and that check isn't always available.

- If a person answers the callback, consider the `askWhenAutoModeCannotCheck` option, added in 0.3.339. Where the check isn't available, actions go to `canUseTool` and are not refused.
- If no person answers, leave the option unset.

**How should a run end when auto mode could not check an action?**

Version 0.3.337 changed such a run to end with `is_error: true` and throw.

- To treat that outcome as a failure, change nothing and catch the error. The same release added `auto_mode_unchecked` to the `permission_denials` entries for these actions, which tells you the ones affected.
- To opt out, set this environment variable:

```sh
CLAUDE_CODE_DISABLE_UNCHECKED_ACTIONS_ERROR=1
```

**Does your app use `acceptEdits`, and does the agent move files?**

Version 0.3.340 removed `mv` from what the `acceptEdits` permission mode covers.

- To review each move, let the command arrive at `canUseTool`, which is where it now goes.
- To let moves run without the callback, add an allow rule such as `Bash(mv *)`.